All users of the Anthropic Console had access to three features as of Anthropic's announcement on October 14, 2024. One automatically refines prompts with Claude, another keeps examples in a structured format, and the third supports consistent grading in the Evaluations tab. Anthropic named them the prompt improver, example management and ideal outputs.